**Q: TypeScript complains that `autoMode` isn't part of `Settings`. Which Agent SDK version has the auto mode keys, and what about blocking writes outside my working directories?**

You need version 0.3.312 or later of the Claude Agent SDK for TypeScript for the auto mode keys. That release added four entries to the `Settings` type:

- `autoMode`
- `skipAutoPermissionPrompt`
- `useAutoModeDuringPlan`
- `permissions.disableAutoMode`

The write restriction came two version numbers later: `permissions.blockWritesOutsideWorkingDirectories` was added to `Settings` in version 0.3.314. Upgrading to 0.3.314 or later therefore gives you all five in the type. Note the nesting, since `disableAutoMode` and `blockWritesOutsideWorkingDirectories` sit under `permissions`, while the other three do not.